**My understanding is that Claude's Todoist plugin only handles tasks, with maybe five or six tools. Is that right?**

No, it is broader than that. The Todoist plugin in the Claude marketplace lists 24 tools. Tasks are one area among several: the tool names also cover projects, sections, comments, activity, collaborators, assignments and workspaces in Todoist. For example, the list includes `add-projects` for projects, `find-sections` for sections, `update-comments` for comments, `find-activity` for activity, `find-project-collaborators` for collaborators, `manage-assignments` for assignments and `list-workspaces` for workspaces. Only five of the 24 have "tasks" in their name.